A ski resort's trail-map app produces two kinds of documents with an agent. A one-off press kit has its own short checklist, and the daily snow report uses the same checklist all season.

Outcomes in Claude Managed Agents (beta) cover both. An outcome is started with a `user.define_outcome` event, whose `rubric` field carries the markdown scoring criteria as an object. For the press kit, set `type` to `"text"` and put the markdown in `content`:

```json
"rubric": { "type": "text", "content": "- Lists every lift by name" }
```

For the snow report, upload the rubric through the Files API, set `type` to `"file"`, and put the file's ID in `file_id`:

```json
"rubric": { "type": "file", "file_id": "file_01..." }
```

Uploading is the option meant for reusing one rubric across sessions.